A backend developer has read plenty of descriptions of AI coding tools but still wonders what an ordinary working session looks like for the people who build one. She would like to watch the team behind the tool doing their normal work with it.

A session from Code w/ Claude 2026 addresses that question. It is titled "Live coding session with Boris Cherny and Jarred Sumner." In it Boris Cherny, Head of Claude Code, and Jarred Sumner, creator of Bun, livestreamed their everyday workflows together. The session was meant to show how the Claude Code team uses Claude Code themselves, which is what she wants to see.

Missing the livestream does not shut her out, because a recording is available. She can watch it from the session's page on claude.com at `https://claude.com/code-with-claude/session/sf-live-coding-session-with-boris-cherny-and-jarred-sumner`.